A consultant builds booking assistants for two hotel chains and holds credentials for both. Before every apply, he runs a shell script that prints which client's account he is signed in to.

The Anthropic Terraform provider performs that check itself. On the Claude API, `organization_id` is mandatory in every provider block; the cloud platforms use other arguments. The ID appears on the Organization settings page of the Claude Console and in the output of `ant auth status`.

```hcl
provider "anthropic" {
  organization_id = "00000000-0000-0000-0000-000000000000"
}
```

Ahead of any plan or apply, the provider verifies that its credentials belong to the pinned organization. A mismatch halts the run:

```text
the configured credentials belong to organization 11111111-..., but the
provider is pinned to organization_id = 00000000-...; refusing to plan or
apply. Use credentials for that organization or update organization_id
```